**Does archiving a federation rule cut off access right away?**

Q: I just archived the federation rule for our old deploy pipeline in the Claude API. That kills all its access on the spot, right?

A: Only partly. Archiving stops token exchange through that rule immediately, so the pipeline's external OIDC identity can no longer trade its identity for a new OAuth access token via that rule. Tokens the rule minted before you archived it are a separate matter: they stay valid until they expire. If the pipeline obtained a token shortly before your call to `POST /v1/organizations/federation_rules/{federation_rule_id}/archive`, that token remains usable for the rest of its lifetime.